A field sales team looking for its sales platform in the Claude marketplace on claude.com can find one that calls itself "the #1 field sales platform." That ranking is the vendor's claim, made in the tagline of its own listing. The product is Badger Maps, which appears in the marketplace under the name Badger Maps (Standard), and its page offers a link labeled "Add to Claude."